"How little can I write and still reach Claude through AWS?" asks the lone developer behind a tabletop-campaign generator. He tests on a workstation where `AWS_PROFILE` is set, and he plans to deploy to containers later.

For a self-hosted Claude Managed Agents server, the Amazon Bedrock configuration in the settings file can be this short:

```yaml
inference:
  provider: bedrock
  region: us-east-1
```

No key appears in the block, because the server signs its calls with whichever credential the AWS SDK's default credential chain locates on the host. On a workstation that may be `AWS_PROFILE` or `AWS_ACCESS_KEY_ID`; in a deployed environment it may be a task role or a pod identity. With a Docker Compose install, each credential variable and file must be passed to the server. The models must also be enabled in the account, and the identity needs Amazon Bedrock permissions.